# FAQ: Claude Code model selection behind a gateway or a host platform

**In a Claude apps gateway session, who picks the version behind `opus` and `sonnet`?**
The gateway does. Claude Code v2.1.352 changed these two aliases, in Claude apps gateway sessions, to resolve to versions that the gateway sets.

**Did those sessions get Opus 5.6 and Sonnet 5.6 in v2.1.354?**
Only conditionally. Claude Code v2.1.354 moved `opus` to Opus 5.6 and `sonnet` to Sonnet 5.6, but in Claude apps gateway sessions the aliases resolved to those models only after the gateway offered them.

**Did the `fable` alias follow its updates there?**
No. `fable` pointed to Fable 5 on every provider in versions before v2.1.154. It moved to Fable 5.1 in v2.1.257 and to Fable 5.2 in v2.1.321, and both moves left out Claude apps gateway sessions.

**How do I stop the `[claude-code:unrecognized_model]` line for a gateway alias?**
Use `modelOverrides`, the Claude Code setting that maps Anthropic model IDs to the strings sent to the provider. Put the alias in as a value, with an Anthropic model ID as the key. For an alias called `gateway-sonnet`:

```json
{
  "modelOverrides": {
    "claude-sonnet-4-6": "gateway-sonnet"
  }
}
```

**Our platform embeds Claude Code. Do our managed model settings still win?**
Not if the platform sets `CLAUDE_CODE_PROVIDER_MANAGED_BY_HOST`. The host's model configuration then takes precedence over managed model settings. A managed `availableModels` allowlist is treated differently and continues to apply unless the host provides its own list.